**Q: Quick check on Zoom Component View: do I subscribe to events with `on` and remove the listener with `off`?**

Yes, that is the syntax. A client in Zoom Meeting SDK Web Component View, created with `ZoomMtgEmbedded.createClient()`, subscribes through `client.on()` and unsubscribes through `client.off()`. Both methods take two arguments, the event name as a string and the callback. The Component View skill of the partner-built Zoom plugin in anthropics/knowledge-work-plugins shows the pair like this:

```javascript
// Subscribe
client.on('event-name', callback);

// Unsubscribe
client.off('event-name', callback);
```

Here `'event-name'` is a placeholder for a real event such as `'connection-change'` or `'user-added'`. In the skill's React example, the handler given to `on` is the same one later given to `off`.